**My script looks for status "ready" and never finds it**

*The Claude Console says our Amazon S3 bucket is Ready, but comparing `status.type` to "ready" always fails. What string does the API use?*

The Admin API calls that state `available`. For a customer-owned Amazon S3 bucket in Enterprise Frontier Safeguards (EFS, in beta), `status.type` takes four values, and two of them are worded differently from the Console label:

- `pending_configuration` is Needs setup: the bucket is registered but not yet activated.
- `available` is Ready: it's activated, and no workspace uses it.
- `active` is Active: at least one workspace is set to use it.
- `draining` is Draining: no workspace uses it now, but at least one did before. Keep that bucket and Anthropic's access to it.